A developer who wants Claude API token use broken down by key, workspace, service tier or context window, and not only by model, can ask the usage report for those splits. The dimension names are `api_key_id`, `workspace_id`, `service_tier` and `context_window`, and the key, workspace and tier splits are unavailable to Claude Enterprise organizations.

```
GET /v1/organizations/analytics/usage
  group_by[]=api_key_id
```

Each name is passed through `group_by[]` on the usage endpoint of the Usage and Cost Analytics API.